**Allow package managers checkbox in Claude Code cloud environments**

**Allow package managers** is a checkbox for Claude Code cloud environments at **Limited** network access. While it's checked, sessions reach the default allowlist of package registries, GitHub, and cloud SDKs as well as the domains you list. Clearing it excludes the default allowlist. In an organization-shared environment, clearing the checkbox can also drop MCP connectors, and checking it again may not bring them back. With the unified HIPAA configuration applied, sessions don't get the whole default allowlist.